Accenture's Pulse of Change report (July 2026) found that only 23% of C-suite leaders reported having achieved sustained, enterprise-wide impact with AI initiatives. Anthropic cited the figure in its September 14, 2026 article "Deploying AI from pilot to production," where it supports the argument that a successful AI pilot doesn't guarantee successful deployment to the rest of an organization.